**I keep seeing things like `~~project tracker` in the productivity plugin's files. Is that a typo or some markdown glitch?**

It is deliberate. In the productivity plugin of Anthropic's knowledge-work-plugins GitHub repository, the files write `~~category` as a placeholder that stands for whichever tool you have connected in that category. So `~~project tracker` does not name one product. For one person it resolves to Asana, for another to Linear or Jira, and it can equally mean any other project tracker that has an MCP server. When you read a double tilde followed by a category name in those files, mentally substitute the tool you connected for that job.